Every few days, the developer of a language flashcard app types "ignore this" into each of the deck-building agent's sessions so that their files don't look abandoned. It clutters the history, and the developer wants a cleaner method.

A self-hosted Claude Managed Agents server has one: an update session request with no changes resets a session's idle time, the time that counts toward the limit after which the session can lose its `/workspace` volume. An administrator must send it, once for each session that is idle or `paused`. In the Python SDK, with `client = Anthropic()` pointed at the server and `session` taken from the session list, the call is:

```python
client.beta.sessions.update(session.id)
```

If the agent itself is paused, the timing is stricter: wait until it is `paused`, and send the requests just before unpausing it.